**Support reply: "My agent was created, but the session returns a 400"**

Thanks for sending both Python calls for Claude Managed Agents (beta). Your agent definition is valid:

```python
agent = client.beta.agents.create(
    name="Code Reviewer",
    model="claude-opus-5-6",
    system="You are a code review assistant with access to GitHub.",
    mcp_servers=[{"type": "url", "name": "github",
                  "url": "https://api.githubcopilot.com/mcp/"}],
    tools=[
        {"type": "agent_toolset_20260401", "configs": [
            {"name": "web_search", "enabled": False},
            {"name": "web_fetch", "enabled": False},
        ]},
        {"type": "mcp_toolset", "mcp_server_name": "github"},
    ],
)
```

The `mcp_toolset` entry points at the server through the name `"github"`, which matches the `name` in `mcp_servers`. You asked whether a missing token here causes the error. It does not, because the agent holds only the server URL.

The session call is also shaped correctly:

```python
session = client.beta.sessions.create(
    agent=agent.id,
    environment_id=environment.id,
    resources=[{
        "type": "github_repository",
        "url": "https://github.com/org/repo",
        "mount_path": "/workspace/repo",
        "authorization_token": "ghp_your_github_token",
    }],
)
```

This is where the token for cloning and pushing belongs. You won't see it in the response, since the API never echoes `authorization_token`.

The cause is your environment, which is `limited`. In that mode, creating a session fails with a 400 error when the agent declares an MCP server whose host is missing from `allowed_hosts`. You have two fixes. Add the GitHub MCP server's host to `allowed_hosts`, or set `allow_mcp_servers` to `true` in the environment's networking, which switches the check off.

You mentioned a Go service and a Java service that also create environments. Go uses `AllowedHosts` and `AllowMCPServers`, and Java uses `allowedHosts` and `allowMcpServers`. For completeness, PHP uses `allowedHosts` and `allowMCPServers`, and C# uses `AllowedHosts` and `AllowMcpServers`.